A forward-compatible handler is an integration that keeps working as new statuses and product surfaces ship for Compliance API remote sessions (Claude Enterprise only). It passes through any `status` or `product_surface` value that it does not recognize, accepts that `product_surface` can be `null` as well as a string, and ignores response fields that it does not expect.